Amara runs IT for an architecture practice that uses Claude Desktop through Amazon Bedrock. Some time ago she configured how long chat sessions are kept, and she wonders whether that configuration is still complete now that staff type into one shared message box.

Anthropic's advice is that admins who set `chatSessionRetentionDays` also set `coworkSessionRetentionDays`. The advice accompanies unified Claude, which combines chat and Claude Cowork and is on by default in current versions of Claude Desktop through Amazon Bedrock, Google Cloud, and Microsoft Foundry. With unified Claude, a message sent on a device that can run Cowork starts a Cowork session, and it starts a chat only on other devices. An architect's message may therefore become either kind of session, so Amara sets `coworkSessionRetentionDays` alongside the `chatSessionRetentionDays` value she already has.